# Questions and answers for beta users of computer use, the Skills API, and the Files API

**What left beta?**
Anthropic announced that computer use, the Skills API, and the Files API were generally available on the Claude Platform. Computer use lets agents operate software they can see, the Skills API manages a developer's own skills (folders of instructions, scripts, and templates), and the Files API stores an agent's documents.

**Was anything entirely new?**
Yes. Computer use added a browser use tool, meant for agents that work in web applications.

**Does a beta integration stop working?**
No. At the announcement, Anthropic said existing beta integrations keep working while developers migrate.

**What does the Files API offer at general availability?**
It gained three things. Files can expire automatically, rate limits are 5x higher, and each organization has 1 TB of storage.

**How does the updated computer use tool differ from the earlier one?**
Instead of a single action per model call, Claude can take several actions in one turn. Anthropic says this lets tasks complete with fewer calls and in less time.

**What changed in the Skills API?**
Anthropic described the generally available version as a simpler API for uploading and versioning your own skills.

**Why were these released together?**
In Anthropic's account, the tools work as a set for building agents that operate software, apply a team's expertise, and return finished files.